Getting Claude's two connector apps into a Microsoft tenant without a Claude account takes two POST requests to the same endpoint, differing only in `appId`. The client app goes first:

```http
POST https://graph.microsoft.com/v1.0/servicePrincipals

{"appId": "08ad6f98-a4f8-4635-bb8d-f1a3044760f0"}
```

The server app follows:

```http
POST https://graph.microsoft.com/v1.0/servicePrincipals

{"appId": "07c030f6-5743-41b7-ba00-0a6e85f37c17"}
```

A Global Administrator sends them from Microsoft Graph Explorer, having consented there to `Application.ReadWrite.All` beforehand. They add M365 MCP Client for Claude and M365 MCP Server for Claude, the apps behind the Microsoft 365 connector.